Claude for Excel builds templates and models inside Excel in two ways. It can populate a template that already exists, as in "Populate this LBO template with a $500M purchase price and 6x leverage." It can also generate a new model from a natural language description, as in "Build a three-statement model from this trial balance." The add-in is generally available on Pro, Max, Team, and Enterprise plans, and it is not recommended for final client deliverables without human review.